**Caching has to be requested by the developer**

Sending the same messages to Claude twice does not by itself produce any caching, as taught in Claude Academy's course on Claude with Google Cloud's Vertex AI. The developer must choose a block in the request and manually mark it as the point up to which Claude's work should be saved. The mark is one extra key on that block, written in Python as:

```python
"cache_control": {"type": "ephemeral"}
```

A block marked this way carries what Claude's prompt caching feature calls a cache breakpoint.